Which Claude models can a platform offer its end customers with Enterprise Frontier Safeguards (EFS) on Google Cloud? Google publishes the answer as a list of covered models. The type of workload matters too: batch prediction is excluded from EFS on Claude models on Google Cloud (Google managed). It isn't the sole restriction, because other limits of the EFS feature, which is in beta (Preview on Google Cloud), apply there as well.